"When helping users, always check the knowledge base first" is the instruction used in Anthropic's IT support example of retrieval grounding, the technique of basing Claude's answers on a fixed information set. The sentence follows the knowledge base entries placed in the prompt, which cover resetting an Active Directory password and connecting to a VPN. It directs Claude to consult those entries and answer from them.